**Before I launch the first eval run to cut spend on a Claude app, which numbers have to be on paper already?**

Two thresholds, one for each of the first two adoption gates in an eval-driven cost-reduction search. The first is the quality band: a named range around the score of the incumbent configuration, inside which a candidate's held-out score must fall. The second is the cost margin: the amount beyond which a candidate must be strictly cheaper. Record the pricing basis next to the margin, since cost is measured on that basis. That means stating which price sheet applies, whether cost is cache-adjusted, and whether promo or standard prices are used. The third gate, which checks that your predicted savings mechanism appears in the data, is also registered before round 1.